One week of full-time focus, or 4-6 weeks when spread alongside other commitments, is the estimated cost of running a complete scientific problem selection process, and going back through steps for iterations raises that by 50%. These figures belong to the Skill 9 meta-framework, part of the scientific-problem-selection skill in the Bio-Research plugin from Anthropic's knowledge-work-plugins repository, which argues that spending this time once spares a researcher years of potential missteps.